Priya maintains the infrastructure code for a small logistics company. She is writing one Terraform report that shows whether each of the company's Claude Managed Agents has its three file-oriented tools switched on, and she wonders whether each tool needs its own handling.

One pattern is enough. In the Anthropic Terraform provider (`anthropics/anthropic`, in public beta), the `anthropic_beta_agents` data source returns agents in its `items` list. Under `items.tools.agent_toolset_20260401.configs`, the `glob`, `grep` and `read` entries each expose the same two read-only attributes:

- `enabled` (Boolean)
- `permission_policy` (Attributes), the permission policy for tool execution

Because the three entries share a shape, Priya reads `enabled` and `permission_policy` the same way from `glob`, from `grep` and from `read`. Both attributes are read-only, so her report can display them, but she cannot set them through this data source.